**An email from Anthropic about moving your projects**

A Pro, Max, or Ultra user who worked in an existing Claude project during the past 30 days receives an email before their projects are moved. The destination is the new version of Claude projects, which is in beta, and so far only some users on those plans are being moved. They can pick up where they left off, since scheduled tasks, files, instructions, and the whole chat history carry over with nothing deleted. Remaining existing projects in chat and Cowork keep the current version until the rollout widens.